**Keeping a model out of reach in Claude Code**

An administrator may want one model gone from Claude Code entirely: absent from the `/model` picker, refused when someone names it, and passed over when the Default option resolves. Those three effects come from listing the model in `deniedModels`, a managed setting available from Claude Code v2.1.283. An allowlist is optional for this. If the organization also has an `availableModels` list of permitted models, the block still wins over that permission; if it has none, the block applies on its own.